**Every week I click through the exact same sequence on a website, and writing it all out as a prompt is tedious. Can I just show Claude in Chrome what I do?**

Yes, in the classic side panel. The Claude in Chrome extension lets you teach Claude a workflow by recording the steps yourself, and Claude learns to repeat them. Recording suits your case well: repetitive browser tasks that follow the same pattern each time.

The condition is the type of side panel. Recording isn't available when the side panel runs as a Claude Cowork session; it exists only in the classic side panel, the previous version. To get there, open the side panel in Chrome, click the three dots in the upper right corner, and select "Switch back to classic."